Making the local church pastor's voice the loudest one in a Christian's life is the goal that CEO Michael Whittle set out for his company. Anthropic's customer case study describes two results that serve it: content work that took pastors hours now takes minutes, and congregations receive material across the week suited to varied learning styles. The product behind both results is Pulpit AI, which uses Claude to turn a sermon into many pieces of content.